**`CLAUDE_AX_ANNOUNCEMENT_HOLD_MS`**

`CLAUDE_AX_ANNOUNCEMENT_HOLD_MS` applies in Claude Code's screen reader mode, the mode that renders flat text without decorative borders or animations. It sets how many milliseconds the screen stops updating after you approve a plan. The default is `1000`, and Claude Code caps the hold at `10000`. The variable is ignored in project and local settings, and it requires Claude Code v2.1.288 or later.

```bash
export CLAUDE_AX_ANNOUNCEMENT_HOLD_MS="3000"
claude
```